**Q: My plan for a Claude chatbot on Amazon Bedrock is to prepend "DO" and "DON'T" lists to every user message, like "mention AWS services" and "don't mention competitors." That's the standard way to do it, right?**

It's the weaker option. Putting all of a chatbot's requirements in the user message has four serious limitations:

- You have to anticipate every possible question and edge case.
- The instruction list becomes unwieldy and repetitive.
- Users see the internal instructions, which clutters the conversation.
- The requirements change depending on the specific question being asked.

A system prompt, meaning instructions passed through the `system` parameter of the Amazon Bedrock `converse` call, is the better approach. Use it to give Claude a role, such as an AWS cloud support specialist, in place of the rule lists.